Kwame, a graduate student who writes simulation code on his laptop, opens Claude Desktop to continue an earlier piece of work and can't see it anywhere among his coding sessions. It used to be in the list, and now it is gone. The tool for this problem is Find missing sessions, which shipped in Claude Desktop the week of December 14–18, 2026. It is on the page that lists all of a user's Code sessions, and it brings back sessions that disappeared from that list. Its scope is sessions on the computer being used, so Kwame runs it on the same laptop where he did the work: he goes to the page with all his Code sessions and uses Find missing sessions there.